**List RBAC Group Members (Claude API)**

List RBAC Group Members is one of the organization endpoints of the Claude API. It lists the members of an RBAC Group. The request uses the HTTP GET method, and the group is named in the URL through the path parameter `rbac_group_id`, which appears between the `rbac_groups` and `members` segments:

```
GET /v1/organizations/rbac_groups/{rbac_group_id}/members
```